# Decision guide: can your organization use EFS on Amazon Bedrock?

Enterprise Frontier Safeguards (EFS) on Amazon Bedrock is a beta offering. Four questions settle whether you can use it and which instructions to follow. Two of them involve a Business Associate Agreement (BAA), and the answer depends on which company signed that agreement with you.

**1. Does your company have a BAA with Anthropic?**
If it does, stop here. EFS is not currently available for your organization on Amazon Bedrock.

**2. Does the traffic include protected health information (PHI)?**
If it does, do not use EFS for that traffic. A BAA with your cloud provider doesn't change the answer, because the PHI restriction holds with or without one.

**3. Will you use EFS yourself, or offer it to your own customers?**
Offering EFS to customers has its own instructions, in the guide called "Offer Enterprise Frontier Safeguards on Amazon Bedrock." Follow that guide in place of the setup path for direct use. If your organization is the user, request access from AWS and complete the setup through AWS. Neither step takes place in the Claude Console.

**4. Do you plan to use the Cyber Verification Program?**
If so, look up what that program needs on Amazon Bedrock specifically, and do it before you rely on the program there.

The first question concerns the organization as a whole, while the second concerns the content of particular traffic. A company with no Anthropic BAA passes question 1 and still has to keep PHI out of anything it sends through EFS.